**Q: Can I bind the Claude Code self-hosted orchestrator's health endpoints to one specific internal IP with `--health-host`?**

No. The flag accepts exactly one value, `127.0.0.1`, and the orchestrator exits at startup if given anything else. That leaves two options. Without the flag, `/healthz` and `/metrics` are served on every network interface. With `--health-host 127.0.0.1`, they are served on loopback only.

Before choosing loopback, check what reads those endpoints, because any client that connects over the network will fail, whether it requests `/healthz` or `/metrics`. The flag requires Claude Code v2.1.334 or later. The orchestrator is the optional process that starts runners as sessions queue in a self-hosted environment, a public beta on Team and Enterprise plans.